**The November 20, 2026 session rule: gradual arrival**

The new session rule for Chat and Cowork unified, announced for the Claude Enterprise Analytics API on November 20, 2026, was not switched on for every chat at once. It was set to arrive gradually, and chats that already existed could switch later than new ones. A chat stayed on the previous rule, which counted it as a session once it moved into a Cowork cloud session (a sandbox where Claude runs code), until the change reached it. Activity from before that point was not recounted, and the API gave no indication of which rule applied to a chat.